Building comes late when Claude for Manufacturing connects an unsupported system. The system is first identified precisely and the need is scoped. The ladder of access options is then worked in order, and the finding and its tier are reported before any construction. A tier is picked, with a record of why and what was ruled out, and credentials are handled narrowly. Only the scoped piece is built and mapped onto the consolidated schema, then tested against real data, and the customer is told how it will break. This sequence is the quick start of `custom-connector`.